**Q: I'm building my own app. Can I get Coinversa Pulse data without going through a Claude chat?**

You can. The Coinversa Pulse listing in the Claude marketplace has a note aimed at builders saying that the same data is available in two other ways: over a REST API, and through live WebSocket streams. It adds that builders also get builder-DEX revenue and user analytics. The data in question is the Hyperliquid information the plugin serves to Claude, such as live positions, liquidations, open interest, funding and order-book depth, so the API and the streams are alternate routes to what the plugin already covers.